**The object for a permission that a role grants**

A role in an organization grants permissions, and the Claude Compliance API lists them through its List Compliance Role Permissions endpoint. For a permission of this kind, the Permissions page of the API reference defines an object and describes it with the words "Permission granted by a role." The name given to that object is `PermissionListResponse`.